**Questions and Answers about the Jotform Connector for Claude**

**What is it, and where is it found?**
Jotform has a plugin listing in the Claude marketplace, with an "Add to Claude" button. The listing presents the connector as a way to create forms, surveys and quizzes and to analyze submissions.

**Does the user have to leave Claude?**
No. Creating forms, editing them and analyzing their responses all take place directly inside Claude.

**What can be done with the responses that a form collects?**
Jotform's listing says that users can view submissions in real time and use natural language to filter responses. It also says that they can have feedback summarized, results compared, trends identified and recurring themes uncovered, and that the connector can generate actionable insights from form data.

**Are there tools for things other than forms and submissions?**
Yes. Apps appear in three tool names: `create_app`, `edit_app` and `download_app_mobile_export`. The listing also includes `create_sign_document`, `generate_qr_code` and `get_embed_code`.

**How many tools does the connector list?**
The count is 24. Besides the six above and the twelve that concern forms, quizzes and submissions, there are `search`, `fetch`, `upload_file`, `get_teams`, `api_request` and `send_feedback`.